An Enterprise user who can hand Claude tasks in the desktop app but finds no such option on the web or on a phone may be missing an owner's approval. On web and Claude Mobile, Enterprise access has to be enabled by an owner, Team access is in beta, and Pro, Max and Ultra plans are included. Claude Desktop for macOS, Windows and Linux (beta) covers all five paid plans. These are the availability rules for Claude Cowork, Anthropic's agentic product for knowledge work, which requires a paid subscription.